One developer looks after both halves of a second-hand bookstore's software: a PHP shop and a Ruby inventory tool. Each needs to request Anthropic organization members, and she can't recall how either language expects the number ten to be handed over.

Both Claude Platform SDKs take `limit` as a named argument on Admin API lists. The Admin API manages the organization and appears in SDK releases from August 26, 2026 on. In PHP:

```php
$client->beta->organization->users->list(limit: 10)
```

In Ruby:

```ruby
client.beta.organization.users.list(limit: 10)
```

What she does with the result decides how much she sees. PHP's `->getItems()` and Ruby's `.data` give one page. To go through all members, she uses `->pagingEachItem()` in PHP (0.55.0 and later) or `.auto_paging_each` in Ruby.